Katana Cloud Inventory in Claude can work alongside a user's other tools, according to its Claude marketplace listing. Under the heading "Work across your tools," the listing says Katana can be combined with the user's store, accounting and team chat connectors, the links between Claude and those apps. It adds that checks and updates can be run on a schedule.